# How to subscribe to task status notifications in MCP

In the Model Context Protocol (MCP) Tasks Extension, a task is a handle for a tool call whose result arrives later. These steps follow SEP-2663 (Final, Extensions Track, created 2026-04-27), which is a historical record; the current specification governs where later changes were made.

Besides answering `tasks/get` polls, a server MAY push status updates as `notifications/tasks` notifications. Their params type is `TaskStatusNotificationParams = NotificationParams & Task`. Pushing is optional for the server.

**1. Declare the extension.** The client's capabilities must include `io.modelcontextprotocol/tasks`. If a client asks for task notifications without it, the server MUST answer with a JSON-RPC error that specifies the missing capabilities. The SEP's example error has code `-32021` (MISSING_REQUIRED_CLIENT_CAPABILITY) and names the extension under `data.requiredCapabilities.extensions`. Its message text is non-normative.

**2. Send `subscriptions/listen`.** This request is covered by SEP-2575. Put the IDs of the tasks to watch in the optional string array `params.notifications.taskIds`.

```typescript
export interface SubscriptionsListenRequest extends Request {
  method: "subscriptions/listen";
  params: {
    // Other existing fields...
    notifications: {
      taskIds?: string[];
      // Other existing fields...
    };
  };
}
```

**3. Read the acknowledgement.** The server confirms with a `notifications/subscriptions/acknowledged` notification. Its `params.notifications.taskIds` holds the task IDs for which the server has agreed to send status notifications, if there are any.

```typescript
export interface SubscriptionsAcknowledgedNotification extends Notification {
  method: "notifications/subscriptions/acknowledged";
  params: {
    notifications: {
      taskIds?: string[];
      // Other existing fields...
    };
  };
}
```

Compare the acknowledged IDs with the requested ones. A task that is missing from the acknowledged list can still be followed with `tasks/get`.